# Worked Example: Repairing the GLP-1 T Cell Project

The Parameter Fixation Strategy skill in Anthropic's bio-research plugin uses a proposal to engineer a T cell that produces GLP-1 (glucagon-like peptide-1) as its case of an over-constrained project, one with too many choices locked in.

**Diagnosis.** Two parameters are fixed at once: GLP-1 delivery and T cell engineering. The outcome is a poor technique-application match. Forcing such a match is one of four over-constraint warning signs that the skill lists. The other three are a description that sounds like "Use X to study Y in Z," total failure when a single assumption fails, and attachment to HOW more than WHAT.

**Repair.** The skill's solution is to unfix one parameter, in either direction. Keeping delivery fixed and floating the cell type lets better options emerge. Keeping the T cell fixed and floating the payload lets better applications emerge.

**Writing it up.** Page 2 of the skill's Parameter Strategy Document gives the choice a structure. Suppose the scientist keeps GLP-1 delivery. That becomes the core fixed parameter, recorded with a rationale, the scientist's advantage (expertise, access or passion) and what it enables. Cell type goes on the list of parameters that should float. Then, for every failure scenario, the scientist names a parameter to unfix and two alternative configurations.

**Building the ensemble.** The same page includes a Project Ensemble, a set of candidate projects that share the core fixed parameter X while the others vary. The template's pattern is X + A + B1, X + A + B2 and X + C + B1, each pointing to its own outcome. In this write-up X would be GLP-1 delivery in all three.